Keeping a real API key out of the sandbox while still letting an agent call an outside service is possible in Claude Managed Agents. The sandbox holds a placeholder, and the true secret replaces it at egress. This behavior comes from storing the secret in a vault as an `environment_variable` credential, the kind meant for non-MCP services: CLIs, SDKs and direct API calls. The protection has a limit, since a service that sends the secret back exposes it to the sandbox.